A design proposal for a marina's berth-assignment agent says, "Managed Agents on Microsoft Foundry; if one hosting doesn't work, try the other." The agent checks tides and boat drafts, and must revise its choice after each result.

Revising between tool calls is interleaved thinking, and the proposal's fallback does not help. Microsoft Foundry (hosted on Anthropic) and Microsoft Foundry (hosted on Azure) both list the feature under the Messages API alone. Neither has an entry for Managed Agents.

On Foundry, the marina agent should be planned around the Messages API, where interleaved thinking is on by default as part of adaptive thinking. Claude Opus 5 is one model with Available status under both hostings. If Managed Agents is essential, the feature is listed for it on the Claude API, Claude Platform on AWS and Claude Models on Google Cloud (Anthropic managed).